**Describing a flight search as an MCP tool**

Consider a flight search that needs a departure city, an arrival city and a travel date. In the Model Context Protocol (MCP), those three required strings go in `inputSchema`, with the date marked `"format": "date"`. The shape of the returned flights goes in `outputSchema`. Adding `"name": "searchFlights"`, `"title": "Search Flights"` and `"description": "Search for available flights"` completes the example tool definition that `tools/list` returns. Its input part reads:

```json
"inputSchema": {
  "type": "object",
  "properties": {
    "origin": { "type": "string", "description": "Departure city" },
    "destination": { "type": "string", "description": "Arrival city" },
    "date": { "type": "string", "format": "date", "description": "Travel date" }
  },
  "required": ["origin", "destination", "date"]
}
```